**Is a customer-managed key live as soon as I hit save?**

*I've rolled out plenty of config changes and normally close the ticket on save. The workspace in question is busy, and I'm moving it to Enterprise Frontier Safeguards.*

Don't count on it being immediate. On a workspace that already serves traffic, the key you select under **Encryption key** in the Claude Console can take up to a day to take effect after you save. Keep the ticket open for that day.

Attaching the key is also permanent, so review the limitations of customer-managed keys, and the features a key turns off, before saving. Enterprise Frontier Safeguards is in beta on Claude Platform.